Phrases such as "someone wants their data", "right to be forgotten", "access request" or "DSAR came in" signal that a Data Subject Access Request (DSAR) needs handling, and so does a pasted access, deletion, portability or correction request. These are the situations that Anthropic's privacy-legal plugin assigns to its dsar-response skill. To start it directly, a user types the command below and then either pastes the email or describes what was asked:

```
/privacy-legal:dsar-response
```